Claude's integration with Android apps connects the Claude app to the system apps on an Android device, so a user can take action directly from a conversation. Claude can draft messages and emails, create calendar events, set alarms and timers, and find locations, all through everyday apps and without copy-paste. The integration is supported on all Claude plans, with two exceptions: members of Team or Enterprise plans can't access the location tool at this time, and health features are in beta on Pro, Max and Ultra plans only.